# Reference Card: Custom Tool Events and Fields in Claude Managed Agents (Python SDK)

A custom tool is one that the agent requests and the client executes. These events travel through `client.beta.sessions.events` in the Managed Agents beta. Permission policies on custom tools require `anthropic` 2.19.0 or later.

**Incoming: `agent.custom_tool_use`**

| Field | Meaning |
|---|---|
| `id` | The call's event ID, such as `sevt_abc123` |
| `name` | Which tool to run |
| `input` | The tool's arguments |
| `evaluated_permission` | allow, ask or deny; selects the client's response |

Running the tool and collecting approval are the developer's job, through functions such as `call_tool(name, input)` and `approved_by_user(name, input)`.

**Outgoing replies**

| Event type | Field holding the call's `id` | Payload |
|---|---|---|
| `user.custom_tool_result` | `custom_tool_use_id` | `content`, a list of content blocks |
| `user.tool_confirmation` | `tool_use_id` | `result`: `"allow"` or `"deny"` |

The ID is identical in both replies, and only the field name differs.

**Which replies each permission needs**

- **allow:** Run the tool and send one result event with the output in a text block. Skip the confirmation.
- **ask:** Send the confirmation, and follow with a result only for an approved call.
- **deny:** Send no reply and do not run the tool, because the server responds to the call on its own.

**Sending a result**

```python
client.beta.sessions.events.send(
    session_id=session.id,
    events=[{
        "type": "user.custom_tool_result",
        "custom_tool_use_id": "sevt_abc123",
        "content": [{"type": "text", "text": "All 42 tests passed."}],
    }],
)
```

Inside a stream loop, replace the literal ID with `event.id` and the text with the value returned by `call_tool(event.name, event.input)`.